A retailer's litigation head has four needs this week: confirming a federal opinion, learning how a state trial judge tends to rule, searching his own document review project, and reading records held with Consilio. He asks which services his assistant can draw on.

The Litigation Counsel Plugin (`litigation-legal`) in Anthropic's claude-for-legal repository names four legal research connectors. CourtListener covers U.S. court opinions, PACER dockets and citation verification. Trellis is a state trial court dataset of dockets, rulings and verdicts, with judge and opposing counsel analytics. Everlaw connects to the user's own eDiscovery projects. Aurora gives read-only access to Consilio ediscovery, with every record cited to source.

His opinion check fits CourtListener, the judge question fits Trellis, a review project hosted in Everlaw fits that connector, and the Consilio records fit Aurora. Citations retrieved through any of the four are tagged with their source.